# Which Claude Compliance API activity records a removal?

Several activity types in the Claude Compliance API feed (`GET /v1/compliance/activities`) describe something being deleted, scrubbed or revoked. Choose the value for the `activity_types[]` filter by asking what was removed.

**A Message Batch.** Use `platform_message_batch_deleted`. It is logged when a batch, along with its results, is deleted through `DELETE /v1/messages/batches/{message_batch_id}`. The `message_batch_id` field gives the deleted batch's ID, such as `"msgbatch_01HX..."`.

**The content of one past version of an agent memory document.** Use `platform_memory_version_redacted`. Redaction wipes what was stored in that specific historical version, and the version remains in the document's history.

**One credential of an OAuth app.** Use `platform_oauth_app_client_secret_revoked`. After this event the app can no longer authenticate with that client secret. Its counterpart, `platform_oauth_app_client_secret_created`, marks the creation of a secret that the app can authenticate with.

**The OAuth app itself.** Use `platform_oauth_app_revoked`. It is one of three lifecycle types, beside `platform_oauth_app_created` and `platform_oauth_app_updated`, and each of them has a required `oauth_app_id` holding the app's tagged ID.

**The consent given to an OAuth app.** Use `platform_oauth_connection_revoked`. An OAuth connection is that consent, and once it is revoked the app cannot obtain new tokens through it. This type has gaps, because some revocations go unrecorded. When the app, or the organization that registered the app, performs the revocation, any record appears only in that organization, and there may be none at all.

| What was revoked | Activity type |
|---|---|
| Client secret | `platform_oauth_app_client_secret_revoked` |
| App | `platform_oauth_app_revoked` |
| Connection (consent) | `platform_oauth_connection_revoked` |